**What AI-first life sciences organizations gain, in Anthropic's view**

Therapies reach patients sooner, safety signals are caught earlier, and insight is pulled from decades of clinical and real-world data. Scientists are left free to concentrate on discovery, while regulatory teams can build stronger submissions. Anthropic attributes these outcomes to AI-first life sciences organizations and treats them as a deeper change than efficiency alone, an argument it makes in the Enterprise AI Transformation Guide for Life Sciences.